# Worked example: a Telegram channel in a Claude Code plugin

Suppose a plugin ships an MCP server, written in JavaScript and run with Node, that bridges Claude Code to Telegram and needs a bot token. The manifest key for this is `channels`, which lists the message channels the plugin provides. With a channel declared, Claude Code can ask the user for its configuration at the moment the plugin is enabled.

This goes in `.claude-plugin/plugin.json`:

```json
{
  "mcpServers": {
    "telegram": {
      "command": "node",
      "args": ["${CLAUDE_PLUGIN_ROOT}/server.js"],
      "env": { "BOT_TOKEN": "${user_config.bot_token}" }
    }
  },
  "channels": [
    {
      "server": "telegram",
      "displayName": "Telegram",
      "userConfig": {
        "bot_token": {
          "type": "string",
          "title": "Bot token",
          "description": "Telegram bot token",
          "sensitive": true
        }
      }
    }
  ]
}
```

**The server path.** `server.js` is bundled with the plugin, so it is located with `${CLAUDE_PLUGIN_ROOT}`, the absolute path of the installed version. That path moves with each plugin update, so anything the server must keep across updates belongs in `${CLAUDE_PLUGIN_DATA}`.

**The binding.** `server` is the only required field of a channel entry. Its value, `telegram`, is the key of a server in this plugin's own `mcpServers`.

**The dialog title.** `displayName` is optional. Without it the configuration dialog would use the server name, `telegram`.

**The token.** The channel's optional `userConfig` has the same shape as the top-level `userConfig`. The user types the token into a masked field, and Claude Code substitutes the saved value for `${user_config.bot_token}` in the server's `env`, so the process sees it as `BOT_TOKEN`.

A channel entry is a strict object, so limit it to these three fields.